Proxy rule events in Claude Tag's Activity Feed records have one field layout: `hosts`, `ports`, `methods`, `hosts_truncated`, `ports_truncated`, `path_pattern_count` and `action`. A proxy rule is either a domain entry or the hosts and paths that get a Bundle credential, and `ccr_agent_proxy_rule_created` and `ccr_agent_proxy_rule_updated` carry these fields for both. Fields such as `hosts` and `methods` are empty if the organization uses a customer-managed encryption key or couldn't be checked for one. The Claude Tag API is a Claude Enterprise-only beta.